**Shorter list entries without restating the schema**

A developer who wants brief items in an agent's JSON lists can add a line to the prompt such as "Keep each signal under 10 words". That kind of instruction shapes content and is optional. No prompt change is required to make the output fit the schema, because the Claude Agent SDK takes care of adherence on its own once structured outputs, its schema-validated JSON feature, are wired into the agent.